**Prompt B beat prompt A by a clear margin in our Claude API eval. Can we ship B?**

Only if you've confirmed that the eval itself is sound. A clear margin says little until you know that the cases, the harness and the grader measure what you think they measure. A broken eval doesn't fail loudly: it still produces confident-looking numbers, and those numbers can point in the wrong direction, so B may be ahead because of a defect in the eval. The same holds when you're comparing Claude models or configurations instead of prompts. Audit the eval before you let it pick a winner, and then decide about B.